To locate the onboarding handbook that Claude just generated, an HR software developer converts the whole reply to a string and searches it with a regular expression for anything resembling an identifier.

The Claude Messages API response already holds the file ID in typed blocks. When an Agent Skill such as the Word Skill `docx` creates a file, the code execution tool reports it through its Bash sub-tool. In the Python SDK, walk the blocks of the `response` returned by `client.messages.create`:

```python
file_id = None
for block in response.content:
    if block.type == "bash_code_execution_tool_result":
        if block.content.type == "bash_code_execution_result":
            for output in block.content.content:
                file_id = output.file_id
```

The outer check selects the tool result blocks, the inner check confirms the content type, and the last loop reads `file_id` from each output. This code parses the result types that current code execution tool versions return. The ID then goes to the Files API for download.